Claude Security scans are stochastic by design, so scanning the same code twice can produce different results. The product, in beta on Enterprise plans, differs from traditional static analyzers, which apply fixed pattern matches. It uses an agent that reasons over the code's context and adapts its analysis on each run. That approach provides the depth needed to catch logic-level vulnerabilities.